An in-house lawyer at a manufacturer hangs up after a call with outside counsel: the hearing date in a supplier dispute has moved. She wants that recorded against the case before she forgets it.

The `/matter-update` skill in the litigation-legal (Litigation Counsel) plugin, part of the GitHub repository anthropics/claude-for-legal, handles this. It appends a dated event to the matter's history file and refreshes the matter's row in the portfolio log. It is meant for new developments, status changes, risk re-assessments, deadline shifts and changes in settlement authority. Its argument hint is:

```
[slug] [brief event description]
```

The slug identifies the matter. She would run the skill with her dispute's slug and a few words about the moved hearing, and Claude would take it from there by prompting for the details.